**Creating, listing, reading and updating federation issuers in Go**

A federation issuer, typed `anthropic.FederationIssuer` in Go, is reached at two paths. At /v1/organizations/federation_issuers, a POST creates an issuer and a GET lists issuers. At /v1/organizations/federation_issuers/{federation_issuer_id}, a GET reads one issuer and a POST updates it. Creating, reading and updating each yield `*anthropic.FederationIssuer`. The Anthropic Go SDK (anthropic-sdk-go) names these calls `New`, `List`, `Get` and `Update` under `client.Organization.Federation.Issuers`.

```go
// Signatures
client.Organization.Federation.Issuers.New(ctx context.Context, body anthropic.OrganizationFederationIssuerNewParams) (*anthropic.FederationIssuer, error)
client.Organization.Federation.Issuers.List(ctx context.Context, query anthropic.OrganizationFederationIssuerListParams) (*pagination.PageCursor[anthropic.FederationIssuer], error)
client.Organization.Federation.Issuers.Get(ctx context.Context, federationIssuerID string) (*anthropic.FederationIssuer, error)
client.Organization.Federation.Issuers.Update(ctx context.Context, federationIssuerID string, body anthropic.OrganizationFederationIssuerUpdateParams) (*anthropic.FederationIssuer, error)
```